Wanting the best possible contract summaries, a legal-tech developer set Claude Sonnet 5.6 to think as hard as it can from the first test. Token usage climbed, the summaries read no better, and a few responses contained no text at all.

The setting involved is `output_config.effort`, and the developer chose `max`. Claude Sonnet 5.6 has five effort levels, and `max` is the one to test last. It can spend many more tokens without improving the result. It can also reach `max_tokens`, the output limit on the request, and return no text, which matches the empty summaries.

A better order starts at `medium`, the default, or at `low` for code that formerly ran without thinking. Compare quality and cost on real contracts at the other levels before trying `max`. The limit is spelled `maxTokens` in Java and PHP and `MaxTokens` in C# and Go.